**My Windows app built on the Zoom Meeting SDK gets an error when it tries to begin live transcription. Could that be because I lack host permission?**

Yes, that is a possible cause. `IClosedCaptionController::StartLiveTranscription()` is the call that starts the live transcription service, the SDK's automatic speech-to-text feature. The Windows captions example in the Zoom plugin (in Anthropic's `knowledge-work-plugins` repository) comments in its failure branch that the call "May need host permission". It words this as a possibility, so print the returned `SDKError` too, as the example does. Below, `g_captionController` is the `IClosedCaptionController*`.

```cpp
SDKError err = g_captionController->StartLiveTranscription();
if (err != SDKERR_SUCCESS) {
    std::cerr << "Failed to start transcription: " << err << std::endl;
    // May need host permission
}
```